# Worked example: changing one override and clearing another

An administrator manages a Claude API workspace that has overrides on several limiter types in one rate-limit group, and two of them need attention. All numbers here are illustrative. The `input_tokens_per_minute_cache_aware` override should become 30,000, and the `input_tokens_per_minute` override should go away.

Both changes fit in one call to Set Workspace Rate Limits, the beta organization endpoint that sets or clears overrides for a single rate-limit group in a workspace: `POST /v1/organizations/workspaces/{workspace_id}/rate_limits/{rate_limit_id}`. The body is:

```json
{
  "limits": [
    {"type": "input_tokens_per_minute_cache_aware", "value": 30000},
    {"type": "input_tokens_per_minute", "value": null}
  ]
}
```

The first item carries an integer, so it sets the override; integers from 0 up to 9007199254740991 are valid. The second carries `null`, which clears the override and falls back to the organization limit. Note that `0` and `null` are different instructions: `0` is an integer and sets an override.

No other limiter type appears in `limits`, so every other type in the group retains its current value.

The 30,000 figure does not displace the organization's limit. Workspace limits of type `input_tokens_per_minute` or `input_tokens_per_minute_cache_aware` apply alongside the organization's limit.

To confirm the outcome, the administrator reads the returned `BetaWorkspaceRateLimit` object, which is the group's entry with the request applied. Items in its `limits` array show `type`, `value`, `org_limit` and `source`, for example `{"type": "workspace"}`. The object also carries `group` (`id`, `display_name`, and a `type` such as `model_group`), `models`, `rate_limit_id`, `workspace_id` and `type: "workspace_rate_limit"`. `GET /v1/organizations/workspaces/{workspace_id}/rate_limits` uses the same shape.